# Getting unstuck or reporting a problem in Claude Code

Two built-in commands serve a Claude Code user who is stuck. To see a list of what the current session offers, type `/help`. To report an issue without leaving the terminal, keep in mind first that Anthropic receives the conversation together with the code it contains. The command for filing that report is `/bug`, also reachable under its alias `/feedback`.